**Q: I assumed that once a plugin skill is installed, everything in its folder sits in context all the time. Is that how it works?**

It isn't. The component schemas of the create-cowork-plugin skill, in Anthropic's anthropics/knowledge-work-plugins repository, describe three levels of progressive disclosure, meaning that skill content is brought in by stages. The first level is metadata, the skill's name plus its description at about 100 words, and only this level is always in context. The second level is the SKILL.md body, the core knowledge at under 5k words, which loads when the skill triggers. The third level is bundled resources (references, examples and scripts), which are unlimited in size and load as needed.